One of a real estate agent's banks shows "Claude can't read this bank." Her instinct is to remove it and start fresh.

In Personal Finance, Claude's beta on Pro, Max, and Ultra plans in the US, that order is backwards: she shouldn't unlink the bank first. She links it again using "Link another account," which is at the top of the page on the web and Claude Desktop, and under the gear icon on iOS and Android. If Claude asks, she chooses "Switch to the new link," or "Keep both" when that option isn't offered. Only afterward, if the old entry is still listed, does she unlink it.

There is one exception. Personal Finance allows up to 16 banks, so someone who already has 16 unlinks the unreadable bank first and then links it again.